# What existing workers do and don't cover on a self-hosted Claude Managed Agents server

Some teams reach self-hosted Claude Managed Agents from a halfway position: they use the hosted service but already run self-hosted sandboxes with their own workers. Those workers remain useful. After being reconfigured to point at the team's server, the same workers can serve it.

How work reaches them deserves a second look. A self-hosted server sends no webhooks, so any automation that reacted to a webhook notification stays silent. Workers poll for work, and the application follows each session on the event stream. The way the task is stated may change as well. Session outcomes aren't available, and defining one returns a `400` error, so the task is described in a `user.message` event.

Two kinds of tools have nothing to do with workers. MCP tools and web tools run without one, and their availability rests on server settings. Both are off after the server is installed. If an agent lacks them, adding workers is the wrong fix, and the setting is the place to look.

Files are where reuse has a firm limit. Uploads aren't possible until the Files API is set up on the server, and even then workers that you start yourself don't get files. On Kubernetes, sandboxes receive files only once copying is also turned on. Clients can't download uploads after setup either. A team whose agents read uploaded files should settle how its workers are started before relying on the ones it already has.